**Fix sequence for "Project has sessions this API cannot delete"**

This 409 from the Claude Compliance API's `DELETE /v1/compliance/apps/projects/{project_id}`, raised for projects in the new projects experience, repeats on every retry until its cause is removed. If a thread is connected to the owner's computer, the owner disconnects the computer from the thread in Claude, resolves the thread, or deletes it, and you then send the delete again. In most cases the owner can instead delete the project in Claude, although that can also leave some sessions. Should neither route work, contact your Anthropic representative and include the `request-id` response header.